To keep spending predictable, the author of a used-car listing checker capped Claude's reasoning at a set number of tokens. After he pointed the Go service at Claude Fable 5.2, this line began producing a 400:

```go
Thinking: anthropic.ThinkingConfigParamOfEnabled(8000),
```

No other number will help. Budget-based thinking, which `ThinkingConfigParamOfEnabled(budgetTokens)` requests in the Anthropic Go SDK, is removed on Fable 5/5.1/5.2, Mythos 5/5.1/5.2, Opus 4.7+ and Sonnet 5+. That range includes Claude Opus 5.5, Claude Opus 5.6 and Claude Sonnet 5.6. All of them answer the call with a 400.

These models use adaptive thinking, in which Claude decides dynamically when and how much to think:

```go
adaptive := anthropic.ThinkingConfigAdaptiveParam{}
params.Thinking = anthropic.ThinkingConfigParamUnion{OfAdaptive: &adaptive}
```

For the cost control he wanted from the cap, he combines adaptive thinking with the `effort` parameter, which balances cost against quality.